**Troubleshooting: collecting output files from a Managed Agents session (Java SDK, beta)**

*The agent finished, but its output is missing from the list.* Output files from a Claude Managed Agents session can take a few seconds to be listed once the session goes idle. A listing made at the moment of idle may be too early, so list again after a short wait.

*The list does not seem tied to my session, or looks incomplete.* Check that the request is scoped with `scopeId(session.id())` and carries the beta `managed-agents-2026-04-01`. Both go on `FileListParams` from `com.anthropic.models.beta.files`. Walk the results with `page.autoPager()` so that every entry is visited.

*My own input files appear among the results.* This is expected: the session-scoped list also holds the files that were mounted into the session. Filter on `downloadable()`, treating an absent value as false.

*It is unclear which client downloads the file.* Listing by session runs on `client.beta().files()`, while the download runs on `client.files()`. Open the download in try-with-resources and copy its `body()` to disk.

A loop with the scoping, filtering and download in place:

```java
var outDir = Files.createDirectories(Path.of("session_files", session.id()));
var page = client.beta().files().list(FileListParams.builder()
    .scopeId(session.id())
    .addBeta("managed-agents-2026-04-01")
    .build());
for (var entry : page.autoPager()) {
    if (!entry.downloadable().orElse(false)) continue;
    try (var download = client.files().download(entry.id())) {
        Files.copy(download.body(), outDir.resolve(entry.id()), StandardCopyOption.REPLACE_EXISTING);
    }
}
```

`Files`, `Path` and `StandardCopyOption` come from `java.nio.file`.